Olga, a QA tester, must trace one question, "What repositories do I have?", through a Claude application that gets GitHub tools over the Model Context Protocol (MCP). The application server holds an MCP client, its bridge to the MCP server that provides the tools. The flow runs in this order:

1. The user's question reaches the application server.
2. The MCP client sends `ListToolsRequest` and receives `ListToolsResult`.
3. The application server sends Claude the query plus the tools.
4. Claude responds with a tool use request.
5. The MCP client sends `CallToolRequest` to the MCP server.
6. The MCP server calls GitHub.
7. The MCP server returns `CallToolResult` to the client.
8. The application server sends the tool result to Claude.
9. Claude's final response goes through the application server to the user.

Olga checks each step in turn.